**Q: I have two jobs to run through the Claude API: tagging thousands of short product reviews as cheaply as I can, and a chat helper that has to be quick but still smart. Same model for both? What strings go in `model`?**

A: Two different models match those descriptions. Claude Haiku 5.5 is meant for fast, cost-effective tasks, which fits the bulk tagging. Its ID is `claude-haiku-5-5`. Claude Sonnet 5.6 is meant for tasks that need both speed and intelligence, which fits the chat helper. Its ID is `claude-sonnet-5-6`. The version numbers differ between the two families, so copy the IDs carefully: Sonnet is at 5.6, while Haiku is at 5.5. Each Messages API request names its own model, so one application can send the tagging to Haiku 5.5 and the chat to Sonnet 5.6.